Messages addressed to one of your Claude Code sessions beyond this machine remain subject to their approval prompt when most other prompts have been turned off. Running in `bypassPermissions` mode doesn't remove that prompt, and neither does working in plan mode in an interactive terminal session that has bypass permissions available. The cross-session messaging safeguard involved is the `isolatePeerMachines` approval prompt.